Two sisters share the work of planning a family reunion. One lives in Toronto and carries an Android phone; the other lives in Zurich and works on a Mac. Both pay for Claude Pro, and both want the agent that watches email and calendars for things to do.

Their devices and plan are covered. Claude Duet, Anthropic's proactive agent, is available on iOS, Android, Mac, and the web to all Pro, Max, Ultra, and Team subscribers. Location is where the sisters differ. Availability excludes the EEA (European Economic Area), the UK, and Switzerland, so the sister in Toronto can use Claude Duet and the one in Zurich falls under the exception. On December 10, 2026, Anthropic said it was working to add support in those three regions.